With a funding deadline close, an oncology postdoc has strong text and no picture. Reviewers need to grasp his engineered-cell therapy at a glance, and his boxes-and-arrows sketch confuses even his labmates.

Claude with the BioRender connector can help: he describes his research or experimental design and gets relevant template and icon suggestions for a clear proposal figure. After connecting his active BioRender account, he could write:

```
I'm working on a figure for a grant proposal about chimeric CAR T cell therapy targeting solid tumors. I need two panels: 1. T cells engineered with chimeric antigen receptors 2. CAR T cells mediate cancer cell death. Can you help me find templates that show CAR T cells receptors and CAR T cells trafficking and targeting cancer cells?
```

The request names the topic, spells out each panel and says what the templates should show. Searching is free on all BioRender plans.